**Troubleshooting: Claude Desktop on 3P ignores the pinned proxy**

*Symptom:* you set `egressProxyUrl` (a fixed proxy address) or `egressProxyPacUrl` (the URL of a proxy auto-configuration script), yet Claude Desktop on 3P isn't using the value you set.

*Is the release too old?* Versions before 1.44121.1 don't act on either key and keep following the OS proxy settings.

*Did the key come from a bootstrap server?* The app discards both keys when they appear in a bootstrap server's response. Only three places count: an MDM profile, registry policy, or a local configuration file.

*Is managed policy overriding a local file?* Once an MDM profile or registry policy sets either of the two keys, both are ignored in the local configuration file. A profile that sets only `egressProxyPacUrl` therefore also disables a local `egressProxyUrl`. Certain other profile keys, `disableAutoUpdates` among them, produce the same result, so a profile with no proxy key at all can still be the cause.

*On Windows, is the value in the right hive?* It should be a `REG_SZ` value named `egressProxyUrl` under `HKLM\SOFTWARE\Policies\Claude`. Placing it under `HKCU\SOFTWARE\Policies\Claude` is appropriate when the rest of your registry policy is there, but user policy is ignored whenever machine policy is present.

*Is the address acceptable?* SOCKS URLs and URLs with embedded credentials (`user:password@`) are rejected by both keys. When the `egressProxyUrl` value carries a user name and password, or begins with anything other than `http://` or `https://`, the app sets the key aside and returns to the OS proxy settings.